**`ant apply`: repo files in, Claude API resources out**

`ant apply` belongs to the Anthropic CLI (`ant`) and is the recommended way to keep Managed Agents resources under version control. It reads definitions from a repository and syncs them to the Claude API. An agent, environment, memory store, vault or deployment is one file each, and a skill is one directory. The command needs `ant` 2.18.0 or later, since earlier releases can refuse to apply some agents and deployments. Check the installed release before the first sync:

```sh
ant --version
```